# Worked example: a consultant cannot switch back in Claude Desktop

Priya has one laptop login and an account in two Claude organizations. Her employer manages Claude Desktop through the Enterprise Admin Console and does not block other accounts. Her client, a Claude Enterprise organization, has the block on other accounts turned on.

**Monday.** Priya's app runs on her employer's configuration. The client's block does not disturb it, because devices already on that configuration stay there until the user signs out or switches away.

**Tuesday.** She chooses the client's organization from the account menu. Claude Desktop restarts, as it does on every move into or out of an admin console organization, and she signs in to Claude again. Leaving also ends her in-app sign-in to her employer's inference provider. Choosing **Log out** would have been the other way to leave.

**Wednesday.** She tries to return and cannot. Having used Claude Desktop signed in to an organization with the block on, while her employer has it off, she cannot switch to her employer on that computer login. Two messages in standard Claude Desktop describe refusals under a block: "Restricted by your admin" marks an organization in the menu that is not allowed, and "This account is not approved by your enterprise admin" means the account is in no allowed organization and can only log out.

**The fix.** Her employer's administrator opens the **Connection** page and copies the organization ID from **Value** under **Desktop sign-in**. The client's administrators add that ID to their **Allowed organizations** list. The client does not use the admin console, so its list sits under **Security** in **Organization settings > Organization and access**.